**How test cases are stored for the AWS code prompt evaluation**

A request such as "Create a Python function to extract the AWS account ID from an ARN" becomes a test case once it is written as a JSON object:

```json
{"task": "Create a Python function to extract the AWS account ID from an ARN"}
```

Several objects of this shape are placed in one JSON array. That array of objects keyed by `"task"` is the evaluation dataset format in Claude Academy's "Claude with Amazon Bedrock" course, where it supplies the inputs used to test a Claude prompt that writes AWS-specific code.